# Review comments on a team onboarding draft for the Claude Code VS Code extension

A reviewer went through a draft guide for new team members and left these comments.

**Comment 1, on the list of sign-in options.** The draft names only subscriptions and Console. Please list all four ways to use the extension: a claude.ai subscription, a Claude Console account, a third-party provider, and an organization's Claude apps gateway.

**Comment 2, on the Console paragraph.** Say what the **Anthropic Console** button does. It signs in with a Claude Console account, usage is paid as API usage, and Claude Code creates an API key in the Console organization during sign-in. Mention **Anthropic Console (no API key)** too, which allows paying for API usage with no key created. Word that part conditionally, since it applies only if the button is on the person's screen.

**Comment 3, on the instruction to keep separate accounts for the editor and the terminal.** Remove it. The extension and the Claude Code CLI use one saved login between them.

**Comment 4, on the feature summary.** "Chat with Claude" covers only part of the extension. Chat includes pointing Claude at files and switching models. Add the rest:

- approving each edit, reviewing a plan first, and undoing changes
- running conversations side by side and resuming earlier ones
- adding MCP servers and plugins, or letting Claude use Chrome
- switching accounts, using a provider, and checking usage